# The portfolio skill in Anthropic's IP Counsel plugin

Anthropic's claude-for-legal repository on GitHub contains a plugin for intellectual property practice named `ip-legal`, also called the IP Counsel plugin. One of its skills, `portfolio`, keeps track of an IP portfolio's registrations, renewals, maintenance fees and use declarations. It has four uses: seeing what is renewing, adding or updating an asset, recording a maintenance filing, and auditing the register for gaps, lapses and use-in-commerce questions. It also receives handoffs from prosecution and clearance work.

The register is the YAML file in which assets are recorded, stored at `~/.claude/plugins/config/claude-for-legal/ip-legal/portfolio.yaml`. The skill reads it when invoked as `/ip-legal:portfolio`, which accepts `--report [--days N]`, `--add`, `--update` or `--audit`.

With no argument, the command does the same thing as `--report`. It lists deadlines falling in the next 90 days in five urgency groups: lapsed/grace, due within window, upcoming, agent-managed and unknown. The `--days` option sets a different window, with 30, 60, 90 and 180 being typical:

```
/ip-legal:portfolio --report --days 180
```

The skill instructs Claude to open each report with the work-product header and end it with the verification caveat. That caveat exists because computed deadlines are reference only: the rules behind them reflect publicly available requirements as of the skill's build date, and those requirements change. Every output is meant to close by sending the user to the relevant registry before filing or paying, for example USPTO TSDR / Patent Center, WIPO Madrid Monitor / Patentscope, EUIPO eSearch or UKIPO online records. The skill's reasoning is that a docketed-but-wrong deadline does more harm than an undocketed one because it creates false confidence, and it singles out "no deadline soon" outputs as especially deserving a second look.